**`--model default` step-down in Claude Code 2.1.332**

`--model default`, along with a Default pick, was changed in Claude Code 2.1.332 to move to an older model when the default isn't available, instead of stopping with an error. In auto mode the move goes only to a model that auto mode accepts. On Microsoft Foundry, the release counted Claude Sonnet 4, Opus 4 and Opus 4.1 as retired, so step-downs stop above them, and a pin to one of them warns that it was retired.